**Transient-error retry policy for 429 and 529**

A transient-error retry policy decides what a Claude API eval harness does with 429 and 529 responses. It can go wrong in two ways. Without retries, the errors appear as spurious failures that can make one variant or one time of day look worse. Zero-delay retrying is the worse mistake: it multiplies cost invisibly and can turn one 429 into a torn-down batch. The correct policy backs off with jitter and caps attempts.